Tomás is building a dashboard of project activity for his design agency, and his TypeScript compiler rejects a variable that he typed as `BetaAnalyticsProjectActivitiesPageCursor`. He had called the shorter of two similar-looking methods. The Anthropic TypeScript SDK's beta organization analytics resource has two project methods, each with its own path and return type.

The one nested under the chat app, `client.beta.organization.analytics.apps.chat.projects.list({ ...params })`, calls GET /v1/organizations/analytics/apps/chat/projects and returns `BetaAnalyticsProjectActivitiesPageCursor`. The top-level one, `client.beta.organization.analytics.projects.list({ ...params })`, calls GET /v1/organizations/analytics/projects and returns `BetaAnalyticsSessionProjectActivitiesPageCursor`, with the extra word `Session` in its name.

```typescript
// client: Anthropic TypeScript SDK client; params: request parameters
// BetaAnalyticsProjectActivitiesPageCursor
const chatProjects = await client.beta.organization.analytics.apps.chat.projects.list({ ...params });
// BetaAnalyticsSessionProjectActivitiesPageCursor
const sessionProjects = await client.beta.organization.analytics.projects.list({ ...params });
```

Tomás's type annotation matches the `apps.chat.projects` method.